**Our Rails app hand-writes a JSON schema hash for Claude and then runs `JSON.parse` on the reply. Is that the only option in Ruby?**

No. The Claude Ruby SDK can build the schema from a class. Subclass `Anthropic::BaseModel`, declare each field, and pass the class itself as the format for JSON outputs, the structured outputs feature that shapes Claude's response:

```ruby
client = Anthropic::Client.new

class Signup < Anthropic::BaseModel
  required :name, String
  required :demo_requested, Anthropic::Boolean
end

message = client.messages.create(
  model: Anthropic::Model::CLAUDE_OPUS_5_6,
  max_tokens: 1024,
  messages: [{ role: "user", content: "Extract: Ana Ruiz asked for a demo." }],
  output_config: { format: Signup }
)

puts message.parsed_output
```

From `Signup`, the SDK derives a JSON schema and transforms it. When the response returns, the parsed result is assigned to `parsed_output` as a typed Ruby object, so you no longer parse the text yourself. Note that the boolean field is declared with `Anthropic::Boolean`.